**A stop button pressed after the budget already stopped the agent**

An operator might press a stop button on a Claude Managed Agents (beta) session that went idle with `budget_reached`, every thread paused at the spending cap. No error comes back, no thread changes state, and the event list shows no trace of the action, since there was no running thread to halt. The session goes forward only when its budget is changed or removed. Open workflow runs are the exception worth knowing, because the action can pause them and a later budget update won't restart them. The event behind that button is `user.interrupt`.